The per-session `secret` on a work item (`Secret` in C# and Go) must reach a self-hosted Claude Managed Agents (beta) worker for memory stores to work, so your code has to forward it. If it doesn't arrive, the work item fails and the log reads `the work item carried no sessions token`, which Go reports as `ErrSessionMemoryNoToken`. The same line appears if memory stores on self-hosted sandboxes aren't enabled for your organization. Contact support when a worker that polls and runs sessions in one process still logs it.